# Self-test: how far does an inclusion proof reach?

These questions concern Anthropic's Access Transparency transparency log (beta, available through the Compliance API). Each event in it is stored as a *leaf*, a deterministic serialization of the event's documented fields. An *inclusion proof* shows that a given event is at its position under a signed checkpoint. Assume that you took one `anthropic_access` event from the Activity Feed and that its inclusion proof verified.

**1. Are the event's leaf fields the ones Anthropic committed?**
Yes. They match the committed leaf byte for byte.

**2. The event also shows `workspace_uuid`. Is that value proven?**
No. It is a served field that no leaf version includes, and the proof does not extend to such fields.

**3. Suppose events gain a new field later. Is it covered from the day it appears?**
Not automatically. Coverage begins once a leaf version includes the field.

**4. You repeat the check for every event that the feed returned, and all pass. Have you seen the whole log?**
That does not follow. Inclusion proofs address only events that you were served and do not show that the feed listed each leaf. To read all committed events directly, fetch the entry bundles, which contain every leaf.

**5. You then read all the entry bundles. Do you now know about every access?**
You know about every committed event. The log does not prove that each access was recorded, nor that an event's account of its access is accurate. Its claim is narrower: what was committed has not changed since.

**6. Does verifying make events arrive sooner or widen what is reported?**
No. Event timing and the scope of Access Transparency are unaffected by the log.